**Q: Someone on our team lost a Compliance Access Key's secret. I noticed the Compliance API settings response has an `api_keys` array. Can I recover it from there?**

No, the secret value is never returned. Each entry in the `api_keys` array of the effective organization settings response holds metadata only:

```json
{
  "type": "compliance_api_key",
  "id": "apikey_01Hx7k2mP9nQ4rS6tU8vW0xY",
  "name": "Compliance Export Key",
  "scopes": ["read:compliance_activities", "read:compliance_org_data"],
  "is_active": true,
  "created_at": "2026-03-14T09:30:00Z",
  "created_by_id": "user_01Jz3a4bC5dE6fG7hI8jK9lM",
  "expires_at": null
}
```

The `type` is `compliance_api_key`. The `id` and `name` identify the key, `scopes` lists the scopes it carries, `is_active` flags whether it is active, and `created_at` and `expires_at` are timestamps. The `created_by_id` field gives the ID of the user who created the key, or `null`.